**Annotated listing: the media-erasure role in an EFS bucket stack**

Enterprise Frontier Safeguards (EFS) can keep retained data in an Amazon S3 bucket that a customer holds. A CloudFormation template creates the bucket and seven IAM roles. This excerpt from `anthropic-efs-${RoleDigest}-media-erasure`, the role behind Anthropic's media purge, omits the external ID condition:

```yaml
Principal: {"AWS": "arn:aws:iam::804820989669:root"}
Action: sts:AssumeRole
Condition:
  StringEquals:
    aws:PrincipalOrgID: o-xxxxxxxxxx
    sts:SourceIdentity: [anthropic-efs-purge]
  ArnLike: {"aws:PrincipalArn": "arn:aws:iam::804820989669:role/anthropic-storage-broker-*"}
```

- **Principal and `ArnLike`.** The caller must be one of Anthropic's `anthropic-storage-broker-*` roles in account `804820989669`. Anthropic reaches the bucket by having a broker assume a role in the customer's account, presenting the stack's external ID as well.
- **`aws:PrincipalOrgID`.** The call must originate in Anthropic's AWS organization. The value `o-xxxxxxxxxx` is a stand-in, so the copy in Anthropic's documentation serves for review and must not be deployed. The Claude Console supplies the deployable file.
- **`sts:SourceIdentity`.** The label is `anthropic-efs-purge`, which differs from the role's suffix. The ingest, read and verify roles use labels that match theirs: `anthropic-efs-ingest`, `anthropic-efs-read` and `anthropic-efs-verify`.

The permissions consist of two statements. `ListMediaVersions` allows `s3:ListBucketVersions` when `s3:prefix` matches `media/*` or `safeguards-data/media/*`. `HardDeleteMediaVersions` allows `s3:DeleteObjectVersion`, a permanent removal, in the same two folders.

Among the ingest, read, maintenance, media-erasure and verify roles, only verify shares that action, and its grant is confined to `verify/` and `safeguards-data/verify/`. Maintenance is limited to soft deletes with `s3:DeleteObject`. Ingest and read cannot delete anything.